**Decision guide: which type and which activation path for a new Zoom host**

Before scheduling a meeting for a newly created Zoom user, a developer makes two choices. The Zoom plugin's "User and Meeting Creation Chain" guide, part of the partner-built plugin in the anthropics/knowledge-work-plugins repository, gives the information for both.

*First, does the user need to host?* The guide identifies four user types by numeric value:

- Type 2, Licensed, is a paid license and can host.
- Type 3, On-prem, is an on-premise deployment and can also host.
- Type 1, Basic, is a free user whose hosting is limited.
- Type 99, None, has no license and cannot host.

The guide's complete chained example creates its user as type 2.

*Second, is the provisioning automated?* If so, the guide recommends the `autoCreate` action, which creates a pre-activated user. Its reason is that `autoCreate` avoids waiting for email activation. The `create` action, by comparison, sends an activation email, and the user becomes active after clicking the link.

*What if the user is created but is not active?* A creation request can return 201 while the user is still pending, because activation has not happened yet. The two solutions are to use `autoCreate` or to wait. Waiting can be done by polling `GET /users/{userId}` until the status is "active", or by listening for the `user.activated` webhook.

*What if a later call returns 404 Not Found?* The guide gives the cause as a user who is not active or not found. When activation is still outstanding, wait for it. Otherwise, verify the user ID.